Deleting a dashboard, or a page, section or theme of one, corresponds to separately named tools in a Claude Marketplace finance plugin: `delete_dashboard`, `delete_dashboard_page`, `delete_dashboard_section` and `delete_dashboard_theme`. A fifth tool with the same prefix is `delete_dashboard_custom_data_connect`. The plugin that lists these five tools for Claude is Aleph, whose tagline reads "Ask, analyze, act on FP&A data," where FP&A is financial planning and analysis.